Priya is adding a sidebar to her agent app that shows users which skills the agent has available. She maintains the list by hand, and her project is pinned to an early 0.1 release of the Claude Agent SDK for TypeScript. She also wants to configure plugins and pass a budget flag, and needs to know how far to upgrade.

Three releases matter. Version 0.1.25 added a `skills` field to `SDKSystemMessage`, holding the list of available skills, so the sidebar can read from that message instead of her hand-kept list. Version 0.1.27 added a `plugins` field to `Options`. Version 0.1.30 added the `--max-budget-usd` flag.

The sidebar alone needs 0.1.25. To get all three additions, Priya moves to 0.1.30 or later.